After a construction firm's housekeeping job fails to remove a finished Claude project, the engineer issues a fresh key with delete permission and tries again. The response is the same 403 Forbidden.

Most 403 responses from the Compliance API mean that a valid key lacks a scope, and on a delete endpoint the message names the required scope after `Needed:`. There is an exception for a project in the new projects experience: the project and file deletes can also return a 403 that is not about scope. This case is a delete refused by organization settings, and it usually carries an error code.

The job should check `error.details.error_code`, the field that distinguishes responses sharing a status and type, before concluding that the key is at fault. Because the code is usually but not always present, the job should log the message as well.